**Telling the model that an MCP tool failed (TypeScript)**

When an outside service does not answer, the model calling a Model Context Protocol (MCP) tool needs to learn about the failure. A TypeScript MCP server gets this by throwing from inside the tool handler: the client is handed a tool result flagged as an error, and the model can read the problem from it. The weather example's `get_alerts` tool throws when its request returns no data, where `alertsData` is the response and `stateCode` is the uppercased US state code:

```typescript
if (!alertsData) {
  throw new Error(`Unable to fetch alerts for ${stateCode}.`);
}
```